**`spendLimits.retrieve`, `list` and `delete` (Anthropic TypeScript SDK, beta)**

`client.beta.organization.spendLimits.retrieve(spendLimitID)` reads one organization spend limit with GET /v1/organizations/spend_limits/{spend_limit_id} and returns `BetaSpendLimit`. `list({ ...params })` sends GET /v1/organizations/spend_limits and returns `BetaSpendLimitsPageCursor`. `delete(spendLimitID)` sends DELETE /v1/organizations/spend_limits/{spend_limit_id} and returns `SpendLimitDeleteResponse`. All three are beta methods of the Anthropic TypeScript SDK; `retrieve` and `delete` take only the ID.

```ts
client.beta.organization.spendLimits.retrieve(spendLimitID) // -> BetaSpendLimit
client.beta.organization.spendLimits.list({ ...params })    // -> BetaSpendLimitsPageCursor
client.beta.organization.spendLimits.delete(spendLimitID)   // -> SpendLimitDeleteResponse
```